**MCP Apps and Enterprise Managed Auth**

MCP Apps and Enterprise Managed Auth are two MCP extensions that developers can use to improve the experience of using a Claude plugin. MCP Apps provides interactive UI inside chat. Enterprise Managed Auth provides zero-touch OAuth for enterprise users. Anthropic said on September 25, 2026 that support for more MCP features and extensions was coming soon.